**Q: Our nonprofit is tiny, and I've always assumed the reporting after a grant is light paperwork somebody squeezes in. Does Anthropic's grant skill see it that way?**

It doesn't. The grant-rfp-writer skill in Anthropic's small-business plugin says that for a small nonprofit, quarterly narrative and financial reporting is real work that has to be staffed. The skill tells Claude to say plainly what the ongoing burden is once an award comes through. The subject also comes up earlier: before a proposal is submitted, Claude is told to spell out what the submission commits the organization to, including the reporting burden that follows a win, and to wait for a yes.